# Administrator briefing: Claude Code on the Claude apps gateway

The Claude apps gateway is Anthropic's self-hosted gateway. An administrator preparing to run Claude Code through it should know four things: where its endpoints are documented, when token counting can cost money, which traffic skips the gateway, and which configuration gateway sessions can't use.

**Endpoint reference.** The gateway publishes its own reference:

```http
GET /protocol
```

The response documents five groups of that gateway's endpoints: sign-in, inference, managed settings, model discovery, and telemetry.

**Billed token counts.** Claude Code uses token counting to track context usage. On this gateway, a `501` response from token counting can lead Claude Code to send a billed model request so that it still gets a count. Sessions signed in with `/login` do this. Claude Desktop sessions do it too, but only if `code` settings are present in the gateway policy.

**Traffic that bypasses a gateway.** Routing inference through a gateway doesn't remove every direct call. Claude Code still reaches `api.anthropic.com` itself for the check on fast mode availability and for WebFetch's domain safety check. Where the network forbids direct egress to that host, developers may see a connectivity error from fast mode even though their ordinary inference requests succeed through the gateway.

**HIPAA configuration.** Eligibility for the HIPAA configuration depends on how a developer signs in and connects, and Claude Code sessions that go through a gateway are excluded from it.